# Briefing: Editing a Skill Under the skill-creator Guide

**Subject.** Step 4 of the skill-creator guide, in the plugin-dev plugin of anthropics/claude-plugins-official, covers editing a newly generated or existing skill. A skill consists of a SKILL.md instruction file plus optional bundled resources.

**Audience.** The skill is being created for another instance of Claude to use. The guide asks the author to include information that would be beneficial and non-obvious to Claude, and to consider what procedural knowledge, domain-specific details or reusable assets would help that instance carry out the tasks more effectively.

**Order of work.** Implementation starts with the reusable files in `scripts/`, `references/` and `assets/`. User input may be required. In a `brand-guidelines` skill, for example, the user may need to provide brand assets or templates for `assets/`, or documentation for `references/`. Example files and directories left by the initialization script should be deleted when the skill does not need them, and most skills will not need all of them.

**Style.** The entire skill is written in imperative/infinitive form, meaning verb-first instructions, and not in second person. The language is objective and instructional: "To accomplish X, do Y" replaces "You should do X" or "If you need to do X". The stated reason is consistency and clarity for AI consumption.

**Content of SKILL.md.** A complete file states the skill's purpose in a few sentences, says when the skill should be used, and explains how Claude should use it in practice. That explanation references all the reusable contents so that Claude knows how to use them.